# A conversation about upgrading a Claude Fable 5.1 tutor

Priya and Tomas maintain a math tutoring service that runs Claude Fable 5.1 on Amazon Bedrock. Long sessions use compaction, where the API summarizes older messages. They also rely on preserved thinking, so the thinking blocks in turns kept after the summary can stay valid.

**Priya:** I'd like to try Claude Fable 5.2. Can we change the model and leave the rest alone?

**Tomas:** Not on Amazon Bedrock. For compaction and preserved thinking, Bedrock lists Claude Fable 5.1 but not Claude Fable 5.2. Claude Opus 5.6 is missing there too.

**Priya:** Where are those two listed?

**Tomas:** On four platforms: the Claude API, Claude Models on Google Cloud (Google managed), Microsoft Foundry (hosted on Anthropic) and Claude Platform on AWS. Microsoft Foundry (hosted on Azure) lists neither.

**Priya:** Claude Platform on AWS sounds closest. What else does it cover?

**Tomas:** Seven models in all: Claude Fable 5.2 and 5.1, Claude Opus 5.6 and 5.5, Claude Sonnet 5.6 and 5.5, and Claude Haiku 5.5. Take the Claude API's list, remove Claude Mythos 5.2 and Claude Mythos 5.1, and you have it.

**Priya:** So we could move first and upgrade later.

**Tomas:** Yes. Claude Fable 5.1 is supported on both AWS options, and on the Claude API, Google Cloud (Google managed) and Anthropic-hosted Foundry. Its one gap is Azure-hosted Foundry.

**Priya:** Would moving get us out of beta, or onto another API?

**Tomas:** No. Every platform that offers the feature marks it Beta, and the Messages API is the only API listed for it anywhere.